**Q: My Claude connector's tool takes several files in one go. I like `include` because it saves me from signing URLs, so can I use it on all the upload targets?**

Use `"omit"` when you return several upload targets. In the experimental `io.modelcontextprotocol/files` extension, an upload target is the object in your MCP server's response that says where Claude sends one file, and `credentials: "include"` makes Claude send it with the tool call's `Authorization` header.

The trouble is timing. With `"include"`, Claude has to start each upload within five minutes of your response, and it can send the files one after another, so a later file may not start in time. With `"omit"`, give each file its own URL that carries its own authorization, such as a short-lived signature.